**SessionStart source `"fork"` in Claude Code**

`"fork"` is a source value that SessionStart hooks started to report in Claude Code 2.1.214, released July 18, 2026. It appeared when a session began as a fork. Before that version, a forked session was reported with source `"resume"`, so a hook written to detect forks by checking for `"resume"` would receive the new value instead.